Web search is a Claude chat feature that lets Claude search the internet and bring up-to-date information and insights into its answers. It expands what Claude knows with real-time data, so the person asking can make better-informed decisions based on current information. The feature works with a specific set of models, among them Fable 5.2, Opus 5.5, Sonnet 5.5 and Haiku 5.5. On Team and Enterprise plans, an Owner or Primary Owner has to enable it for the workspace before members can use it.